**`unexpected tool_use_id` after compaction with an async tool**

*I drop everything before the summary once compaction fires. A long async job reported back later and the Claude API rejected it. Why?*

You removed the messages that held the call. Under threshold compaction (beta, `compact_20260112` edit), an async tool call is running at the `compaction` block when its latest earlier `tool_result` has `status: "running"`. In that case, return the block as you normally would, but leave every original message in place ahead of it. The API uses those messages to match later `tool_result` blocks to their call, and when they are missing it returns the `unexpected tool_use_id` error. Don't delete them the moment the job finishes either: they need to stay after the call ends.